An advisor covering for a colleague inherits a briefing and needs to know how current the numbers are, what total they rest on, and whether any holdings were left out.

The Data Note answers this. In the prep doc from the `/pre-meeting` skill of the Claude for Financial Advisors plugin, it gives provenance for everything below it:

- the sources and their as-of dates;
- which saved portfolio the analytics ran on, only if they ran;
- the research read's Sources lines, as returned, only if that read ran;
- the total the figures are computed on, and the positions it excludes;
- the household's reference, named once in the form that every figure carrying one reuses, the Executive Summary included.

A fee-basis line appears only when a read carrying the analytics platform's own advisory-fee assumption is included. If the analytics or research did not run, the Data Note says nothing about them.